A Claude user who selects **Continue with Claude** while adding an MCP connector doesn't hand their Claude credentials to the connector's product, because the product is never sent them. If the request covers nothing beyond the user identifier, email address and name, approving it gives the developer's OAuth app no ability to charge the person or to use Claude for them. These limits apply to signing in with Claude, which is in beta.